After each click in a gym's desktop membership program, a home-made bot posts a separate message telling Claude what happened. That pattern breaks down once Claude requests two actions in a single turn.

The computer use toolset (`computer_toolset_20260801`) on the Messages API expects one reply for the whole turn. Run the calls, then append a single `user` message holding a `tool_result` block for every `tool_use` block Claude sent. Each result points back to its call through `tool_use_id`, which repeats the call's `id`, and echoes `toolset_name`. For a click followed by typing, with a model such as `claude-opus-5-6`:

```json
{
  "role": "user",
  "content": [
    {"type": "tool_result", "tool_use_id": "toolu_01HqCF3nJ4Vzr8sTkPZ2wxYA",
     "toolset_name": "computer", "content": [{"type": "text", "text": "OK"}]},
    {"type": "tool_result", "tool_use_id": "toolu_01Ppr3sZ3TnE9m6VUu4RyH2K",
     "toolset_name": "computer", "content": [{"type": "text", "text": "OK"}]}
  ]
}
```

Then call the API again.